The agent toolset of Claude Managed Agents is the group of built-in tools that Claude can use autonomously within a session: `bash`, `read`, `write`, `edit`, `glob`, `grep`, `web_fetch` and `web_search`. Its release status is beta, and that status is the same on every model. Picking a different Claude model for an agent does not change it. Adding the toolset to an agent configuration as `agent_toolset_20260401` turns on all of these tools by default, although the two web tools are not available on Amazon Bedrock.